Kwame built an MCP tool that forwards Claude Code's approval requests to a teammate, and he passes it with `--permission-prompt-tool`. It works well during the day. His overnight runs, though, sit waiting for an answer until someone returns in the morning.

That tool is a permission host: something that answers permission requests for a run. The other kind is an Agent SDK app with a `canUseTool` callback. When a run has a host, Claude Code waits for it to answer each permission request, unless the `--permission-prompts none` flag is passed or the `permissions.denyInsteadOfPrompting` setting is in place. Runs with a host are where the flag matters most.

Kwame adds `--permission-prompts none` to the overnight `claude -p` command. Claude Code then stops consulting his tool, and calls that still need approval are denied unless a `PermissionRequest` hook allows them.